**Manual permission mode**

Manual is the permission mode in Claude Desktop's Code tab whose settings key is `default`. While it is active, Claude Code asks for your approval before it edits a file or runs a command. Changes come with a diff, and you accept or reject each one individually. Select Manual whenever you want to be the one approving changes.